**The test customer's job in a Linked billing trial**

A test customer lets a developer see which organization pays before real customers use Linked billing, the Claude API beta that bills requests to a customer's Claude organization. It is a second Claude organization belonging to the developer. It must pay Anthropic directly, by invoiced billing or with credit that can pay for these requests. Approval on its behalf comes from a test user: someone holding its Admin or Billing role who is on the app's **Test users** list.